A maintainer of a busy repository wants pull requests to receive a written review from an automated pipeline, with nobody sitting at a terminal to start it or copy the results over. She goes looking for an existing example to study.

Anthropic's anthropics/claude-cookbooks repository on GitHub contains one: the slash command file `.claude/commands/review-pr-ci.md`. It reviews a pull request and posts the review to GitHub. It fits her case because it is designed for CI/automated environments, where CI means continuous integration. The frontmatter, the metadata block at the top of the file, describes it this way:

```
description: Review a pull request and post the review to GitHub (CI/automated use)
```

The command takes one argument, `$ARGUMENTS`, which is the number of the pull request to review. That number is then used in the `gh` commands that fetch the pull request and post the review.